Rules on paper are not enough for Noura, a developer advocate who learns best from finished work. She is building a skill for a Claude Code plugin and wants real examples to model it on.

The skill-development skill in Anthropic's plugin-dev toolkit recommends studying the toolkit's other skills as templates, since they demonstrate its best practices. It pairs each with a strength:

- `../hook-development/` for progressive disclosure (detail loaded only when needed) and utilities
- `../agent-development/` for AI-assisted creation and references
- `../mcp-integration/` for comprehensive references
- `../plugin-settings/` for real-world examples
- `../command-development/` for clear critical concepts
- `../plugin-structure/` for good organization

Noura's skill needs thorough reference files and a tidy layout, so she opens mcp-integration and plugin-structure first, then checks hook-development to see how utilities are handled.